Sourcegraph launched an experimental project to bring more context sources into its integrated development environment, according to Anthropic's case study on the company. System monitoring metrics were the example given of such a source. The aim was to enhance the accuracy and relevancy of code suggestions from Cody, Sourcegraph's AI coding assistant, and the improvement was to take advantage of the 200K context window available in every Claude 3 model.